**How `drop_block_probe.py` interprets what the Claude API returns**

The probe is a replay script for preserved thinking, the check on Claude Fable 5.2, Opus 5.5+ and other models that each replayed `thinking` block still matches the conversation before it. It adds the beta header `thinking-binding-controls-2026-08-01` and sets `thinking.block_binding.prefix_mismatch_behavior` on every Messages API request.

| What comes back | How the probe treats it |
|---|---|
| A `thinking_mismatch_allowed` entry in `input_transformations` | The behavior field was stripped before reaching the API. The turn is not evaluated and the run is inconclusive. |
| A `reason` other than `prefix_binding_mismatch`, `model_binding_mismatch` or `organization_binding_mismatch` | Flagged as `WARN`. |
| An `anthropic-thinking-prefix-mismatch` header with detail | `pattern` and `changed_validated` are printed on the "why:" line. |

The first row follows from an API rule: a request that sets the field never gets that entry type, so seeing one proves that the request differed from what the probe built.

A `WARN` reflects a vocabulary that is still growing. Later checks add `type` and `reason` values, and your own parser should ignore entries that it does not recognize.

The "why:" line is a pair of hints: the shape of the edit, in the words that the diff script `prefix_diff.py` uses, and the first path in the request that changed. The API supplies this detail only for blocks created by your own organization, and otherwise the header holds just the bare fact. The header is also unpublished and can change or vanish without notice. Only some drop reports and `error`-mode 400s carry it, streams can miss it, and a partner cloud's proxy may not pass it on.